# How to turn on Claude's built-in browser for your organization

The built-in browser is a browser inside Claude Desktop that Claude uses for web tasks. It appears in the app's side panel and works with accounts that users sign in to there or import. These steps apply to Claude Team and Enterprise plans.

**1. Check the default for your plan.** You may have nothing to change.

- Team plans have the built-in browser on by default.
- Enterprise plans have it on by default unless the organization has turned it off.
- Organizations that have enabled HIPAA have it off until an owner turns it on in **Organization settings > Capabilities**.

**2. Change the setting.** Sign in to Claude as an Owner or Primary Owner, go to **Organization settings > Capabilities** (https://claude.ai/admin-settings/capabilities), find **Built-in browser**, and turn it on. The same control turns it off.

**3. Confirm that users have the desktop app.** The built-in browser runs in Claude Desktop on macOS, Windows, and Linux, where it is listed as beta. Nothing else has to be installed, but the desktop app needs to be open and online. When the desktop app is online, the built-in browser is available on web and mobile too.

**4. Announce the change.** On Enterprise plans, Claude doesn't notify users automatically when the built-in browser is turned on, so send word through your internal channels. A useful announcement says where the browser appears (the side panel), that Claude Desktop must be open and online, and that users reach their accounts by signing in inside the browser or importing them.